Every citation that the Claude for Legal plugins produce is tagged by source, and a connector's output should support that practice. A provider of an MCP (Model Context Protocol) connector is therefore asked to return, along with the content, its source, the retrieval date and an identifier ready for use in a citation. The CONNECTORS.md guide in anthropics/claude-for-legal lists this requirement under the name "Provenance in results."